**Decision guide: five HTTP 400 errors from the Claude platform Workspaces API**

The status code alone does not separate these five Workspaces API errors, since all of them arrive as HTTP 400. The `error_code` value tells you which situation applies.

**If the code is `baa_confirmation_required`:** your organization has a Business Associate Agreement (BAA), and a BAA does not cover Enterprise Frontier Safeguards. The request changed nothing. Make the change in the Claude Console, and confirm there that no protected health information (PHI) will be sent to the Workspace.

**If the code is `key_profile_mismatch`:** carrying out the request would have left the External Key and the Workspace without the same user profile. The rule is that a key and its Workspace share one user profile, or neither has one.

**If the code is `storage_profile_mismatch`:** the same kind of rule was broken for storage. A Workspace and its storage need an identical user profile, or none on either side. Read the `field` string in the error's details to learn which storage setting disagrees with the Workspace's user profile.

**If the code is `user_profile_cleared`:** a user profile was deleted earlier, and that delete removed it from the Workspace. A user profile can't be attached to that Workspace again, so create a new Workspace for the user profile.

**If the code is `workspace_member_limit_exceeded`:** the workspace has reached its member limit. Anthropic sets that limit for the workspace.